**Briefing: Anthropic's December 2025 guidance on skills and MCP**

*Background.* Anthropic published "Extending Claude's capabilities with skills and MCP servers" on December 19, 2025. The company wrote it in response to two of the biggest questions customers had raised since the launch of Skills: "How do skills and MCP work together? When should I use one versus the other?" An update on the article, dated December 18, 2025, reports that Anthropic has published Agent Skills as an open standard for cross-platform portability.

*Core position.* Model Context Protocol (MCP) connects Claude to third-party tools. Skills teach Claude how to use those tools well. According to Anthropic, pairing them makes it possible to build agents that follow a team's own workflows, as opposed to generic processes that require constant correction.

*Claimed benefits.* Anthropic lists three results of using both together.

1. **Clear discovery.** The skill carries institutional knowledge about which sources matter for which tasks, so Claude stops guessing where to look.
2. **Reliable orchestration.** The skill states the sequence of a multi-step workflow explicitly, which makes the workflow predictable. Anthropic notes that without a skill, Claude might pull data and format it before checking whether it has everything.
3. **Consistent performance.** The skill sets out what "done" looks like for the team: the right structure, the right level of detail and the right tone for the audience.

*Longer term.* Over time, the article says, teams accumulate collections of interrelated skills and connections that give Claude expertise in their specific domain.